**Q: Suppose the seller's disclosure cites a statute that looks wrong. Will the diligence skill just tell me what the statute really says?**

Only with the text in hand. The diligence-issue-extraction skill in Anthropic's claude-for-legal corporate-legal plugin covers cases where a user, deal-team note or sell-side disclosure cites a statute for a proposition that seems incorrect. If the text is not available from a connected research tool or the virtual data room, Claude is told not to invent a description. It marks the point `[statute unretrieved — verify]`, then retrieves and quotes the text, asks the user to paste it, or flags it for outside counsel.

The skill reasons that a confident wrong description of a real statute is worse than "I don't know", because a memo citing a fabricated subchapter is harder to un-believe than a gap.